If a session you expected is missing from the output below, run the command again after a pause. The dispatcher, which manages sandboxes for a self-hosted Claude Managed Agents environment on Kubernetes, emits the matching lines on a 5-minute cycle.

```bash
kubectl -n cma logs deployment/cma-dispatcher --since=6m \
 | grep "could not check the claim's session" | grep "403 Forbidden"
```

Use your environment's namespace instead of `cma`. The output lists sessions whose `/workspace` volumes an upgrade from 0.16.0 or earlier can delete, one per line, with the session given after `session_id`.